The Learn with Coursera plugin, listed in the Claude plugin marketplace, works in three steps. First it diagnoses what the user needs. Second, it searches Coursera's catalog in real time and delivers the content that matches. The third step, named Path Finder, recommends what the user should do next. Catalog search and content delivery depend on the Coursera connector being enabled.